**Q: I'm new on the legal ops side and want to come prepared. What information will Claude need from me about the signers when I use /signature-request?**

Have four kinds of detail ready. In its signing-configuration step, the /signature-request skill from Anthropic's Legal Productivity Plugin (anthropics/knowledge-work-plugins) tells Claude to gather:

- **Signers:** who needs to sign, with names, emails and titles.
- **Signing order:** sequential, where people sign one after another, or parallel, where they need not wait on each other.
- **Internal approval:** whether anyone must approve before the counterparty, the other side of the deal, signs.
- **CC recipients:** who should receive a copy of the executed document.

This is the third of the skill's four steps, after the pre-signature checklist and before routing.